When raw recording cannot start, a Zoom meeting bot can still try to record in two other ways. It attempts local recording next, and if that also fails it attempts cloud recording. The log message "All recording methods failed" appears only after all three have been unsuccessful. In the Meeting SDK Bot (Linux) guide of the Zoom plugin in anthropics/knowledge-work-plugins, every attempt goes through one controller, an `IMeetingRecordingController`:

```cpp
IMeetingRecordingController* ctrl = 
    meetingService->GetMeetingRecordingController();
```